**Granted the wrong repo by mistake and removed it a minute later. Fully undone?**

*It was on a Claude Tag Bundle's write access list, and sessions were running.*

Not necessarily. With the Claude Tag API (beta, limited to Claude Enterprise organizations), the update does reach running sessions, though not immediately. Beyond that delay, Claude can keep access in four ways, whether you removed one entry or cleared the list:

1. A person also gave the repository read-only access in claude.ai. It then appears in the read-only list, and you need to send both lists without it.
2. Another of the session's Bundles grants write access.
3. A running session keeps whatever it already copied from the repository.
4. The Bundle retains access that its lists leave out, such as a personal account's repositories.